`wait_for_idle` and `list_events`, two tools of the Managed Agents MCP server (TypeScript) in anthropics/claude-quickstarts, hand the backend agent's words to the frontend model in the chat client. The quickstart says to treat that output as untrusted data, since the agent may have read web pages or repo files. The tools return it inside a JSON text block, and the tool descriptions are fixed strings. `list_events` also clips each field at 4,000 characters and returns a page of at most 500 events.